To join a meeting, start one or clean up from a React Native component, code built on `@zoom/meetingsdk-react-native` calls wrapper methods like `zoom.joinMeeting`, `zoom.startMeeting` and `zoom.cleanup`. Timing matters, because none of the wrapper's methods should be called until the provider, `ZoomSDKProvider`, has finished initializing. A component obtains the `zoom` wrapper through a hook:

```tsx
const zoom = useZoom();
```

The partner-built Zoom plugin in anthropics/knowledge-work-plugins shows this arrangement, inside a component named `MeetingActions`, in its Provider Hook Pattern example.